**Questions and answers: refining a first draft in Claude Design**

*What happens before a draft appears?*
When a design system has been imported into Claude Design, Anthropic's product for building visuals from a description, Claude builds with that system's real components. It checks its output against the system and makes corrections before showing the draft. One or several systems can be imported, from a GitHub repo, design files, a local codebase, or raw uploads.

*Can the user change a single element?*
Yes. Any element can receive a comment, and text can be edited directly.

*How are spacing and color adjusted?*
Claude creates adjustment sliders for tuning spacing and color.

*What about layout?*
Layout controls support quick visual and aesthetic shifts, including dragging, resizing, and aligning elements directly.

*Can editing continue in Gamma?*
Gamma says so. In its words: "Generating a deck is the easy part now; making it yours has always been the hard part." The company says it built the connection with Anthropic so that anything designed in Claude can move straight into Gamma, fully editable.

*How can a whole team work on an early concept?*
Miro says that connecting with Claude Design "means a concept can land on that canvas early, ready for the whole team to refine and build on together," referring to its shared canvas built for collaboration.